A developer for a community theater's streaming page turned off the on-screen subtitles in embedded rehearsal calls, as the director asked. The running text of what people said still appears, and he can't find the switch that removes it.

There may be no complete switch in the client. The Zoom plugin in Anthropic's knowledge-work-plugins repository lists enabling captions, and hiding captions while the transcript still shows, as common Zoom Meeting SDK questions. Its reference "Forum-Derived Top Questions (Meeting SDK)" answers them by separating what host or account policy controls from what the SDK UI controls. Some transcript and caption behaviors are server-side policy and are not fully suppressible from the SDK UI alone. The developer's next step is to work out which side governs the transcript he sees, which may mean looking at host or account policy.